A controller has two exports open, and both begin with a summary tab followed by an inventory tab. She needs to know which workbook is which before reviewing them.

The tres-report-analyzer skill, from the TRES Finance plugin for Claude Code, separates them by the remaining tabs. According to the skill, a Ledger Reconciliation export contains `Summary`, `Inventory Reconciliation`, `Running Token Reconciliation`, `Running Fiat Reconciliation`, `Historical Token Reconciliation`, `Historical Fiat Reconciliation` and `Roll Forward Reconciliation`.

A Cost Basis Roll Forward export shares the first two tabs, `Summary` and `Inventory Reconciliation`, and then has a `raw_data` tab with Cost Basis columns, about 29 columns in all.

The controller can check the same way: the seven-tab workbook with running, historical and roll forward tabs is Ledger Reconciliation, and the one with a cost basis `raw_data` tab is Cost Basis Roll Forward.